Sofia inherited a web project with a folder called `tests/kane/` and a set of end-to-end tests written in the project's chosen framework. After a refactor, she wants to confirm the app still meets those criteria.

The `run-kane-tests` skill, part of the Kane CLI Agent Tests plugin in the Claude marketplace, applies here. It is intended for use only when the user asks to run, execute, verify or check end-to-end tests, agent tests or the criteria in `tests/kane/`. A request from Sofia to check the criteria in that folder matches. Tests written in the repository's own framework are run with the repository's own runner, so she keeps the tooling her project already has. The plugin works locally by default, and real-browser runs with Kane CLI stay off until she allows them.